Seeing `approved` on a spend limit increase request tells you the outcome but not the route. In the Claude Enterprise Spend Limits API, the status can follow from any of three events: an admin approved the request explicitly, a different admin action raised the member's spend limit, or Anthropic support raised a spend limit on the organization's behalf. Whichever applied, the request's `spend_summary` is `null` and the status is terminal.